Notifications, a to-do list and support requests each have one tool named for them in an accounting plugin for Claude. The exact identifiers are `notifications`, `todo_list` and `submit_contact_support_request`. They appear alongside the record, report, preference and attachment tools on the Claude marketplace page for QuickStart, the plugin that carries the tagline "AI-powered accounting".